Ravi wrote a long release skill for Claude Code and put its most important instruction, tagging only after tests pass, in the last paragraph of `SKILL.md`. In lengthy sessions Claude seemed to lose that step once the conversation had been condensed.

The explanation lies in how Claude Code treats invoked skills at compaction, when it summarizes the conversation history to fit the context window. The bodies of invoked skills are added back afterward, up to a per-skill token limit and a total token limit. A large skill is truncated to fit the per-skill cap. Once the total budget is exceeded, the oldest invoked skills are dropped first.

Truncation keeps the start of the file, so Ravi moves the tagging instruction near the top of `SKILL.md`. The reordering doesn't prevent the skill from being dropped if it is among the oldest invoked.